# Briefing: What `/semester-handoff` Reads and Writes

**Subject.** `/semester-handoff` belongs to Claude for Law School Clinics, the legal-clinic plugin in Anthropic's GitHub repository anthropics/claude-for-legal. Its end-of-semester products are per-case transition memos and a cohort summary, intended to give the incoming students a clean transfer of the departing students' work.

**Location.** The plugin's files sit under one configuration directory, `~/.claude/plugins/config/claude-for-legal/legal-clinic/`.

| Path in that directory | Direction | Contents |
|---|---|---|
| `CLAUDE.md` | Read | Clinic profile, semester dates, practice areas, supervision style |
| `deadlines.yaml` | Read | All active deadlines, grouped by case |
| `client-comms/[case-id]/log.md` | Read | Communications history for one case |
| `handoffs/[semester]/[case_id].md` | Written | Handoff memo for one case |
| `handoffs/[semester]/_summary.md` | Written | Cohort summary |

Beyond these files, the skill uses the case files and intake summaries that the clinic maintains, plus the student roster showing who owns what going into the handoff.

**Memo layout.** Each memo begins by identifying the case ID, practice area, outgoing and incoming students, supervising attorney and client. Its sections are Where we are, Pending deadlines, What's been done, What's open, Client relationship, Documents drafted / filed, Communications history summary, Professor's flags for incoming student, and First-week priorities for incoming student. The closing lines name the preparer and the date, and name the reviewing attorney if the supervision model applies.

**After writing.** The last step routes the output according to the clinic's supervision model. Three models exist: formal queue, configurable flags and lighter-touch.